`mcp__` and `ant__` are prefixes that Claude Managed Agents (beta) reserves. A custom tool, meaning a tool that your own code runs, cannot have a `name` that begins with either one. Names of built-in agent tools, such as `bash` and `read`, are unavailable as well. When a self-hosted sandbox worker wraps an MCP server and one of the server's tools breaks either rule, rename that tool before declaring it. A server tool called `mcp__inventory`, for example, could be declared as `inventory_lookup`.